A high school algebra teacher looks over his leveled worksheets and asks Claude to change one problem for group B. It is a small fix, and he assumes Claude will open that one Word file and alter it.

The `k12-lesson-differentiation` skill, in Anthropic's `anthropics/k12-teacher-skills` repository, prescribes a different route on its Word path. Claude is told never to edit a generated document directly. The changes go into `differentiation.json`, the file the documents are rendered from, in the skill's step 5d. Claude then reruns the same command used for the first render, with `$OUTPUT_DIR` as the output folder:

```bash
bash scripts/render_all.sh differentiation.json "$OUTPUT_DIR"
```

Every document re-renders, meaning the teacher plan and all three worksheets, and the skill describes this as instant. Revisions depend on the working files that the script wrote earlier, which is why Claude leaves them in `$OUTPUT_DIR`.